**Everyone on my team types their own version of the same long prompt when reviewing a PR or deploying to staging. Can Claude Code turn that into something reusable that we all share?**

Skills are the Claude Code feature for this. A skill packages a repeatable workflow so that your team can share it. For your two cases, you could create one skill called `/review-pr` for pull request reviews and another called `/deploy-staging` for staging deployments.

Choose a skill when the thing you want to capture is a workflow that gets repeated. Standing guidance such as coding standards or preferred libraries belongs in `CLAUDE.md`, the markdown file in your project root that Claude Code reads at the start of every session.